**Ports `6275` and `6278` in the MCP Inspector container**

Port `6275` is the MCP Apps sandbox port of the MCP Inspector. MCP Apps are tools that carry a UI widget, and using the Inspector's **Apps** tab in Docker requires publishing this port alongside `6274`:

```bash
docker run --rm -p 127.0.0.1:6274:6274 -p 127.0.0.1:6275:6275 \
  ghcr.io/modelcontextprotocol/inspector
```

Port `6278` must be published too for an app that declares `_meta.ui.domain`. Keep the same number on the host and container sides of each mapping, because the browser is handed the in-container port.